**Our organization manages Claude Code plugins centrally for the command line. My understanding is that those carry over to the desktop app now. Correct?**

That's correct. With the April 2026 redesign, the Claude Code desktop app reached parity with CLI (command-line interface) plugins. Anthropic says that plugins your organization manages centrally work in the desktop app exactly the way they do in your terminal. The same holds for Claude Code plugins that you have installed locally on your own, so both centrally managed and locally installed plugins behave the same in the two places.